While tidying up naming in the Anthropic SDK for TypeScript, Aiko notices a label that the SDK sends in a request header. She finds its spelling inconsistent and prepares a small pull request to give it a cleaner name.

The label is a value of the `x-stainless-helper` header, one of two comma-joined list headers in the Claude SDKs (the other is `anthropic-beta`). The CLAUDE.md contributor file of `anthropic-sdk-typescript` tells contributors not to rename any of these values, and it gives two reasons. The values are shared with the other Claude SDKs, so they are not the TypeScript repository's alone. Telemetry also matches on them, which means the exact string matters.

Aiko drops the rename from her cleanup and leaves the existing `x-stainless-helper` value exactly as it is spelled.